A museum's audio-guide developer has two hundred narration scripts ready to upload as project files. This morning, an admin added the museum's own encryption key to its Claude Enterprise organization. Should the upload start now or wait?

Waiting is the better plan. A customer-managed encryption key (CMEK) takes effect up to a day after it is added. Chats and project files that are added or updated after that point are indexed for search under the organization's key. Data written before the key takes effect is encrypted with Anthropic's key, and content added on the day the key is added might be missing from search until its next update.

She postpones the upload until a full day has passed. One date also matters: for a key added before December 10, 2026, content added between key setup and that date might be missing from search until it's next updated.